Contractors have just joined the Slack workspace at a design agency, and Mei, the operations manager, wants to know whether they can now use Claude there or whether something more is required. The answer is in the Claude Compliance API's effective organization settings, fetched with `GET /v1/compliance/organizations/{organization_id}/settings`.

The string setting `claude_in_slack_access_mode` reports who may use Claude Tag, which people reach from a connected workspace such as Slack. It takes one of three values:

- `open`: anyone in a connected workspace
- `require_linked`: members who have linked their Claude account
- `require_permission`: members whose role allows it

If Mei sees `open`, the contractors qualify simply by being in the connected workspace. With either other value they need to be members who have a linked account or a permitting role.